**`session.status_terminated` and `session.status_idle` as loop exits (Claude Managed Agents)**

`session.status_terminated` and `session.status_idle` are the two events that tell a client when to leave its event loop, the code that reads a Claude Managed Agents session's event stream. On `session.status_terminated` the loop breaks. On `session.status_idle` the client inspects `stop_reason`: any value other than `requires_action` means break, while `requires_action` means the loop keeps running.